After moving from the Claude API to Claude Platform on AWS, a video-game studio checks its quest-design assistant. The tool routes work among Fable, Opus, Sonnet and Haiku models, and it shortens long design sessions by summarizing early brainstorming and resending the newest turns untouched. Does the routing table need pruning?

It does not. For keep-tail compaction, in beta with the header `compact-2026-09-04`, Claude Platform on AWS lists the same models from those four families as the Claude API. They are Claude Fable 5.2, 5.1 and 5; Claude Opus 5.6, 5.5, 5, 4.8, 4.7 and 4.6; Claude Sonnet 5.6, 5.5, 5 and 4.6; and Claude Haiku 5.5, fourteen in all. The difference lies in the Mythos family: the Claude API lists four Mythos models for this feature, and Claude Platform on AWS lists none.